Joon, an intern on a team that uses gitlab.com, asks Claude to open a merge request for his first finished task. Instead of a link, he gets a printed list of instructions about creating a token, while Claude starts reviewing his code.

This is how Claude Code's `/ship` command can respond when it lacks a saved sign-in for gitlab.com, bitbucket.org, or Azure DevOps. Joon proceeds in this order:

1. He follows the printed steps to create and save the token in another terminal. On GitLab, that is a personal access token with the `api` scope.
2. He lets Claude's review finish.
3. He types the same `/ship` command again.

If a sign-in dialog appears instead, he follows its steps. A token won't make `/ship` push on these hosts with a Claude API key, cloud provider, Claude apps gateway, or HIPAA-ready organization.